**When an MCP server can ask Claude Code users for a form or a browser flow**

An MCP server that wants to request input both through a form dialog and through a browser link needs Claude Code to permit both elicitation modes. Two kinds of connection get that permission. The first is any connection on protocol revision 2026-07-28. The second is a connection on 2025-11-25 or an older revision to a stdio, `sse`, `http`, or `ws` server in the user's Claude Code MCP configuration, provided Claude Code is v2.1.287 or later. Server authors can see this in the client capabilities sent at connection time, which in both cases contain `elicitation: {form: {}, url: {}}`.